**Which matching rule applies? Host, domain and URL lists in self-hosted Claude Managed Agents**

Several settings on a self-hosted Claude Managed Agents server take lists of destinations, and each one matches differently. Choose the setting by what the agent needs to reach.

**A Git repository.** Use `git.allowed_hostnames`. With no list, the server accepts no repositories. The match is exact: `example.com` doesn't admit `git.example.com`, and wildcards aren't available. An entry permits port 443 unless it names a port, in which case it permits that one port, as `git.example.com:8443` does.

**A Git host with a private address.** Add the hostname to `git.private_hostnames` as well, and leave off the port. This setting is file only and draws its names from `git.allowed_hostnames`. For a hostname that it doesn't list, the server connects to public addresses alone.

**Web pages.** The `web_search` and `web_fetch` tools are governed by one of two lists. Pick `web_tools.allowed_domains` when agents should read only the domains you name. Unlike the Git list, each entry also covers its subdomains. Pick `web_tools.blocked_domains` when you want to name domains that no agent can read. Set one of the two, never both. A separate setting, `web_tools.max_content_tokens`, limits how many tokens of a single fetched page `web_fetch` returns to the model.

**MCP servers protected by an OAuth authorization server.** Each entry of `agent_identity.wag.authorization_servers` needs `urls`, a set of URL prefixes, along with `issuer`, which must be the exact issuer URL in the authorization server's metadata. A prefix matches whole path segments, and the scheme, host and port must be the same. The prefix `https://mcp.example.com/tools` therefore matches `https://mcp.example.com/tools/search` but not `https://mcp.example.com/toolsets`. The prefix `https://mcp.example.com`, having no path, covers every path.